Some stages of a vulnerability-discovery pipeline take several turns, and others can run as separate calls in a chain. Threat modeling is the first kind: a draft is bootstrapped from the code, then refined in an interview with the application owner, and the result lands in `THREAT_MODEL.md`. Finding bugs, triaging them and reporting them are the second kind, with schema-conformant JSON as the output. In the April 2026 Claude Cookbook vulnerability detection agent, written with the Python Claude Agent SDK, the multi-turn stage is a `ClaudeSDKClient` session and the chained stages are separate `query()` calls.